A maintainer automates bug sorting for an open-source project. The agent starts at low effort, later moves to default effort and gains one more tool. Both changes invalidate the Claude prompt cache, and the maintainer wants evidence on when to make them.

Anthropic measured these two changes on long issue-triage sessions, using an earlier Claude model that does not run the prefix check:

| Timing of the changes | Cost per session |
| --- | --- |
| Mid-session | $0.95 USD |
| On the request that triggered compaction | $0.92 USD |
| On the first request after compaction | $0.75 USD |

Accuracy differences stayed within run-to-run noise. The $0.92 case saved little because that request still carried the whole conversation and rewrote it.

Waiting until just after compaction was cheapest. On a model that does run the prefix check, editing `tools` can return a 400 error, so the maintainer should add the tool in a message, which is in beta.